**Q: I assumed every Claude JSON-extraction request has to set `tool_choice`. Is that right?**

Not in every case. The sentiment and classification examples in the Claude Cookbook's recipe on structured JSON with tool use (April 3, 2024; Anthropic Python SDK, `claude-haiku-5-5`) pass no `tool_choice` parameter at all. They rely on the prompt, which wraps the input in XML tags such as `<text>` or `<document>` and then names the tool outright:

```python
query = f"""
<text>
{text}
</text>
Use the print_sentiment_scores tool.
"""
```

`print_sentiment_scores` is the custom tool defined for the sentiment task, and `text` is the passage to score. The classification prompt follows the same layout with `<document>` tags and "Use the print_classification tool." Both examples still print a fallback message if the response holds no matching tool call.